The quarterly adoption report for a gym chain's northern region should count only that region's cloud conversations with Claude, begun from July through September. Right now the job pulls every region and every date, then discards most rows in a spreadsheet.

Both cuts can happen in the request to the Compliance API's `GET /v1/compliance/apps/sessions/remote`, available to Claude Enterprise organizations with the `read:compliance_user_data` scope. Without `organization_ids[]`, the list spans every claude.ai organization that the Compliance Access Key can read. Passing that parameter, with up to 500 values, narrows the list to the northern region's organizations.

Four parameters bound creation time with RFC 3339 timestamps: `created_at.gte`, `created_at.gt`, `created_at.lt` and `created_at.lte`. For the third quarter, these cURL arguments include July 1 and stop before October 1:

```bash
--data-urlencode "created_at.gte=2026-07-01T00:00:00Z" \
--data-urlencode "created_at.lt=2026-10-01T00:00:00Z"
```